# Briefing for reviewing counsel: §512(f), defects and citations in the ip-legal takedown skill

**Subject.** The takedown skill in the ip-legal plugin of Anthropic's claude-for-legal repository drafts and triages DMCA notices. It describes 17 U.S.C. §512(f) as creating liability for knowing material misrepresentations, and the provision matters on both sides of a takedown.

**When your client sends.** The in-chat preview in `--send` mode closes with a note, shown only there, saying that the notice is a draft for attorney review and is not ready to send. Sending it is a sworn statement with §512(f) exposure, so a licensed attorney must review it, edit it and take professional responsibility before submission. The note ends: "Do not send this unreviewed."

**When your client receives.** In `--respond` mode, a notice counts as defective if a §512(c)(3)(A) element is missing, the perjury statement is absent, or the signer lacks apparent authority. Hosts may act on such notices anyway, but the sender's §512(f) exposure grows and so does your client's leverage. A bad-faith takedown may also support a §512(f) claim brought on the client's own schedule, which the skill calls "its own fight." That possibility appears under Option D, ignoring the notice and leaving the content down, which suits cases of small harm where the client wants to avoid the federal-jurisdiction admission and deal with the sender separately.

**Host failures.** If the host gave no notice or opportunity to counter under §512(g), the issue lies with the host, apart from any dispute with the sender.

**Citations.** Cases and statutes must be verified on a legal research tool and tagged `[Westlaw]`, `[CourtListener]`, `[user provided]`, `[model knowledge — verify]` or `[web search — verify]`. The `verify` tags take priority in checking. Thin results from a configured tool call for presenting options to the user, with no silent supplement from web or model knowledge.